# Timeline of one session in the Modal self-hosted sandbox demo

Anthropic's claude-quickstarts repository includes a demo at `managed-agents/self-hosted-sandboxes/modal` that runs each managed-agent session in its own Modal Sandbox. The self-hosted environment acts as a work queue, and two Python files move a session through it.

1. **A webhook arrives.** Anthropic sends `session.status_run_started` to the Modal app `modal_sandbox_webhook.py`. The app takes POST requests only, limits the body to 1 MiB, and checks the signature.
2. **The queue drains.** After those checks, the SDK poller, `client.beta.environments.work.poller(drain=True, auto_stop=False)`, drains everything that is queued. Work items whose environment or ID shape is wrong are skipped.
3. **A Sandbox is found or started.** When the session already has a live Sandbox, the webhook reuses it. Otherwise the claimed session gets a new one.
4. **The runner authenticates.** Inside the Sandbox, `sandbox_runner.py` decodes the sessions token from the `ANTHROPIC_WORK_SECRET` environment variable and builds its Anthropic client with that token.
5. **The item is serviced.** The runner calls `handle_item()`, the per-item form of the SDK worker, which services the one work item that the webhook already claimed.
6. **The runner winds down.** Idle handling follows the SDK default. Sixty seconds after a `session.status_idle` event carrying `stop_reason: end_turn`, the runner exits, and any other event resets that clock. Apart from the idle policy, the Sandbox has a hard timeout of one hour.